# Private AI Sessions and the Handoff Problem: The Firecrawl Case

Firecrawl is a software startup based in North America. More than 1.5 million users rely on it to bring information from the live web into the AI tools they already work in, and Replit, Zapier and Retell are among its customers. Its Alexandria library offers AI agents one API that covers official data providers, Firecrawl's own indexes and the live web.

Anthropic's case study on Firecrawl describes a company that already used Claude widely. Its engineers worked in Claude Code, other teammates ran their own Claude chats, and in January the company built a Claude-powered bot for its support system. Most of that work, however, took place in sessions that only one person could see, which made the handoff the weak point. Eric Ciarla, cofounder and Chief Growth Officer, described it this way: "Someone could investigate a problem with AI, but the rest of the team saw only the answer or the pull request they chose to share." The next person on the task had to rebuild the background, the assumptions and the failed attempts that remained in the first person's session.

Support paid the highest price. A single customer question can call for code knowledge, account context and product history, and it often pulled several people in. An engineer had to stop and reconstruct the problem each time before work on an answer could begin. When support asked for better internal tools, those requests added one more handoff before the customer got an answer.

Firecrawl's response was Claude Tag, Anthropic's agent for team channels. Team members tag Claude into the Slack threads where their work already happens. Claude Tag reads the entire thread and posts its work back into it, so colleagues can see that work and steer it.